A team that wants one project's uploads hidden from other projects in the same organization needs two things on the Claude Files API: a workspace reserved for those files, and API keys scoped to that workspace as the only means of accessing them. The reason is that one workspace is open very widely. All service accounts, and all users whose organization role permits API access, can use it whatever other workspaces they belong to. That workspace is the Default Workspace.